**The `iterations` list under `usage`**

`iterations`, found under `usage` in a Claude API response, is the attempt log for server-side fallback, the beta feature (`server-side-fallback-2026-07-01`) in which the API retries a refused request on another model. Each model that ran appears there, in the order it ran. Because the caller receives a single response even when several models were tried, `usage.iterations` is the first field to open when debugging. For the category of each refusal, turn to the response's `fallback` blocks.